A QA engineer has cloned anthropics/launch-your-agent and wants to try the skill end to end without leaving generated files scattered at the top of the repository. The project's CLAUDE.md describes the procedure. The skill is triggered in Claude Code from either the project copy or the installed copy, and a companion command runs the close-out:

```
/launch-your-agent
/wrap-up
```

Tests are run inside `test-runs/run-NN/`. That location is gitignored scratch space and is safe to delete. The reason for working there is that the skill generates a `./my-agent/` folder, which would otherwise pollute the repo root. The engineer runs the test from a run folder, finishes with `/wrap-up`, and can remove the folder afterwards.